`RGBToYUV420`, from the Zoom plugin's Windows Send Raw Video example in anthropics/knowledge-work-plugins, treats the three YUV planes differently. It stores a Y (brightness) value for every pixel. The U and V (color) values are calculated at quarter resolution, only for pixels whose `x` and `y` are both even, and they go to index `(y / 2) * (width / 2) + (x / 2)`.

```cpp
yBuffer[y * width + x] = (char)Y;

// U and V at quarter resolution
if (y % 2 == 0 && x % 2 == 0) {
    int uvIndex = (y / 2) * (width / 2) + (x / 2);
    int U = ((-38 * R - 74 * G + 112 * B + 128) >> 8) + 128;
    int V = ((112 * R - 94 * G - 18 * B + 128) >> 8) + 128;
    uBuffer[uvIndex] = (char)U;
    vBuffer[uvIndex] = (char)V;
}
```